**Once I give Claude a tool on Amazon Bedrock, does every reply come back as a tool request? I'm new to this and assumed that passing tools meant it would always use one.**

No. In a multi-turn conversation with tools on Amazon Bedrock, each response from Claude can go one of two ways. Claude may ask your application to call a tool, or it may answer the user directly. Offering a tool does not commit every turn to using it.

Your code therefore needs two paths. When Claude requests a tool, run it and send the results back so the conversation can continue. When Claude answers directly, record the answer and run nothing. The stop reason returned with every response, `response["stopReason"]` in Python, tells you which path applies: the value `"tool_use"` marks a tool request.